**What `llm_program()` returns**

`llm_program()` is the call that runs a LlamaIndex `MultiModalLLMCompletionProgram` in the Claude Cookbook multi-modal notebook (Python, March 8, 2024). The program was built with `output_cls=TickerList`, a Pydantic class, and an `AnthropicMultiModal` LLM. Its return value was a parsed Pydantic object rather than a JSON string, and printing it displayed the `fund` field and a list containing one `TickerInfo` object.

```python
response = llm_program()
print(response)
```

```
fund='ARKK' tickers=[TickerInfo(direction='Buy', ticker='TSLA', company='TESLA INC', shares_traded=93664, percent_of_total_etf=0.2453)]
```